**We're comparing server-side and client-side fallback on Claude Platform. Does only one of them remember which model took over after a refusal?**

No, both remember. With either approach, the turns that follow a fallback stay on the model that answered the refused request. What differs is the mechanism:

| Approach | What holds later turns on the answering model |
| --- | --- |
| Server-side fallback | Sticky routing |
| Client-side fallback | Its fallback state |

So continuity across turns isn't a reason to prefer one over the other. If Claude Fable 5.1 declines and `claude-opus-5` replies, either approach continues on `claude-opus-5`. One model to note in your comparison is Claude Haiku 5.5, which has no server-side fallback.